A systems administrator at a university has one stray entry to remove from the Claude Tag configuration. It blocks requests that a research group needs. He has a terminal open and does not want to write a program for a single change.

One curl command does the job. The entry is a Bundle Domain, and the beta Claude API's Delete Bundle Domain method removes it. He sets `BUNDLE_ID` to the Bundle's identifier (starting with `capp_`), `DOMAIN_ID` to the Bundle Domain's identifier (starting with `apr_`) and `ANTHROPIC_API_KEY` to his key, then runs:

```bash
curl https://api.anthropic.com/v1/organizations/claude_tag/bundles/$BUNDLE_ID/domains/$DOMAIN_ID \
    -X DELETE \
    -H 'anthropic-version: 2026-10-21' \
    -H 'anthropic-beta: experimental-claude-tag-2026-10-21' \
    -H "Authorization: Bearer $ANTHROPIC_API_KEY"
```

A 200 response with `type` set to `"bundle_domain_deleted"` confirms it. The requests the entry blocked are then decided by what else covers them.